**Q: I'm a new admin and I'd like to tidy up the roles in our Claude Enterprise organization. Being an admin, I can delete any of them, right?**

No. Look at `source.type` on each role returned by the Claude API's List RBAC Roles endpoint, `GET /v1/organizations/rbac_roles` (Claude Enterprise organizations only).

A role whose `source.type` is `"built_in"` is provisioned by Anthropic, and your organization's administrators cannot change or delete it. A role whose `source.type` is `"custom"` is one that your administrators can both change and delete, so those are your cleanup candidates.

Further `type` values may be added, so filter on `"custom"` directly instead of selecting everything that isn't `"built_in"`.